A share can change while it runs, and the Zoom Video SDK for Web reports those changes through events beyond `active-share-change`. An app that wants to resize its container reads `payload.width` and `payload.height` from `share-content-dimension-change`. One that tracks sharing privileges reads `payload.privilege` from `share-privilege-change`. A sharer switching windows, or other changes in content, shows up with `payload.userId` in `share-content-change`.

```javascript
client.on('share-content-dimension-change', (payload) => {
  console.log('Share dimension:', payload.width, 'x', payload.height);
  // Resize container if needed
});
```